Seeing what changed after a user profile event takes a lookup, as the payload has IDs and neither the profile nor the restriction or ban itself. These events belong to the Claude API's organization webhooks beta, and Anthropic doesn't send them while delivery isn't live. Put `data.id` into `GET /v1/user_profiles/{id}`, and read a `404` as a deleted profile. PHP code calls `$client->userProfiles->retrieve()`, Rust `client.user_profiles().retrieve()`, C# `client.UserProfiles.Retrieve()`, Java `client.userProfiles().retrieve()`, and Python or Ruby `client.user_profiles.retrieve()`.